**Workbook formatting rules in report-builder**

The report-builder skill in Anthropic's small-business plugin lists five formatting rules for its XLSX workbook:

- The header row is bold and frozen.
- Currency is formatted as currency and percentages as percentages, not as raw floats (unformatted decimal numbers).
- Deltas, the changes versus a comparison, have their own column and are not jammed into the value cell.
- Negative numbers appear in parentheses or in red, consistently.
- Each tab has a footer row naming the data source and the pull timestamp.